# Questions and Answers: Which Copy of a Plugin Dependency Did Claude Code Install?

In Claude Code, a plugin can depend on another plugin and limit it to a version range. For git-backed plugins, those ranges resolve against release tags such as `secrets-vault--v2.1.0`.

**How can I see the version that a constraint resolved to?**
Run `claude plugin list` in your shell. When the dependency was resolved from a tag, its version ends in a commit suffix of 12 characters, as in `2.1.0-8713c5b11005`.

**The maintainer force-moved a release tag to another commit. Will a new install get the old cached files?**
No. The next install fetches what the new commit contains and doesn't reuse the stale cached copy.

**I added my marketplace as a local folder path. Do tags matter there?**
For a plugin that the marketplace references by a relative path, they matter if the folder is a git repository, because constraints then resolve against that folder's tags. A folder that isn't a git repository has no tags to consult, and Claude Code installs the dependency from the folder's present contents.

**Can auto-update use something other than a tag?**
It can in one case involving several plugins. When the ranges that installed plugins set on a shared dependency overlap, but no tag lands within the overlap, auto-update falls back to the copy the marketplace currently offers.

**Does that fallback ignore the ranges?**
The ranges still apply. Claude Code compares that copy's `version` with each installed plugin's range, and it skips the update if the version is outside any one of them.